**Q: Hundreds of support cases, none depending on another, too much text for one context window. Small model asking a big one for tips?**

That describes the advisor strategy, which suits serial work. Your job matches the other Claude multimodel shape, the orchestrator. It fits work that fans out across genuinely independent files, documents or cases, especially when there is more than one context window of it.

Here the frontier model runs the loop. It plans the job, dispatches the pieces, and synthesizes the results, while the bulk work is delegated. What you spend on the frontier model scales with how hard the pieces are to coordinate.

Check that the cases really are independent, and build the pairing only if it beats a single model's whole curve of score against spend.